Why would a working Claude API request start failing with status 400 after only the model ID changed? If the new ID pointed to the Sonnet model released on June 30, 2026, two migration changes could explain it. A request carrying `thinking: {type: "enabled", budget_tokens: N}` asked for manual extended thinking, which had been removed. A request that moved `top_k`, `top_p` or `temperature` away from its default was also refused. Both rules came with Claude Sonnet 5, whose ID is `claude-sonnet-5`.